**My Cowork plugin uses placeholders like `~~chat`. I believe I also need a file explaining them. Is that so, and what goes in it?**

Yes. When a Claude Cowork plugin uses `~~category` placeholders for tools, Anthropic's create-cowork-plugin skill calls for a `CONNECTORS.md` file at the plugin root. The file explains that each placeholder stands for whatever tool the user connects in that category, and it includes a table of category, placeholder and options. The skill's template has two rows:

```markdown
| Category | Placeholder | Options |
| --- | --- | --- |
| Chat | `~~chat` | Slack, Microsoft Teams, Discord |
| Project tracker | `~~project tracker` | Linear, Asana, Jira |
```